# Code review: a changelog script that uses Claude Code's `/goal`

The submitted script runs a goal, which is a completion condition that Claude keeps working toward, in non-interactive mode:

```bash
claude -p "/goal CHANGELOG.md has an entry for every PR merged this week"
```

The author notes that it "seems to hang."

**Comment 1: add auto mode.** Using `-p` is right, since it runs the goal's whole loop in a single invocation. This goal has to change `CHANGELOG.md`, though, so include `--permission-mode auto` to let Claude edit files.

**Comment 2: the silence is probably the output format.** Under the default text output, Claude's final response is printed once the loop has ended. A run with many turns can look stuck until then. With `--output-format stream-json --verbose`, every message is emitted as the loop proceeds.

**Comment 3: expect several turns.** `/goal` wraps a prompt-based Stop hook scoped to the session. At the end of each turn, Claude Code sends the condition and the conversation so far to your configured small fast model, which answers not yet met, met, or impossible, with a short reason. A "not yet met" answer sends Claude into another turn with that reason as guidance, which is why one command can run for a while.

**Comment 4: say how to stop it.** Add a note that interrupting the process with Ctrl+C stops a non-interactive goal before it resolves.

Suggested revision:

```bash
# Press Ctrl+C to stop the goal before it resolves.
claude -p "/goal CHANGELOG.md has an entry for every PR merged this week" \
  --permission-mode auto \
  --output-format stream-json --verbose
```